A newly hired estimator is handed a geometry estimate and asks how she can trace each number back to the drawing, and whether anyone checked the model itself.

The path C2 build in Claude for Manufacturing's rfq-to-quote skill, which models a part from its drawing, covers both. Features are built prismatic first: sketch, extrude, hole or cut, fillet, chamfer. Each feature row carries four things:

- its dimension
- its tolerance as read
- its `reading_basis`
- its view and zone

The view and zone tell her where on the drawing to look. After the features are built, the skill has Claude read back the bodies, bounding box and volume, and check them against a hand calculation from the drawing's dimensions. Both the read-back and the hand calculation are recorded in `model_checks`, so she can compare the two there.